"I have about a minute and a half between calls," the managing partner tells junior associate Leila Haddad. Leila is holding a long discovery analysis that Claude prepared for a distribution-agreement lawsuit, and she dreads cutting it down by hand tonight.

Claude can condense and reformat its findings into other formats, such as a one-page executive summary or a memo. Leila continues the same conversation and states the audience, the focus and the length:

"Condense this analysis into a one-page memo for our managing partner. Focus on the three biggest problems with their case, our strongest evidence, and recommended next steps. Make it scannable so the situation can be grasped in 90 seconds."

That request turns the full analysis into a short page that covers the weak points of the opposing side, the best evidence and what to do next.